**`roles` and `source_type` on a group record**

A group record in the Claude Compliance API has an ID like `rbac_group_...` and includes the fields `roles` and `source_type`. The `roles` array lists the IDs of roles assigned to the group, and they match the IDs returned by List Compliance Roles. `source_type` is `direct` for a group created manually through claude.ai, or `scim` for one synced from an external identity provider through SCIM (System for Cross-domain Identity Management).